**Q: Checking my understanding: for audio quality in the Zoom Meeting SDK for Windows, two people have to be actively sending audio, not just present in the meeting?**

That's right. The service quality example in the Zoom plugin for Claude (Anthropic's `knowledge-work-plugins` repository) states the requirement for `GetAudioConnQuality` as at least 2 users actively sending audio. The method reports on the local user and returns a `ConnectionQuality` enum value. With `true` it gives the quality of the audio the local user is sending, and with `false` it gives the quality of the audio being received.

```cpp
// Get quality of audio YOU ARE SENDING
ConnectionQuality sentQuality = meetingService->GetAudioConnQuality(true);

// Get quality of audio YOU ARE RECEIVING
ConnectionQuality receivedQuality = meetingService->GetAudioConnQuality(false);
```